**"It only guesses" leaves too much out**

A backend developer is preparing a lunch talk for colleagues who will soon start using Claude. Her draft slide reads, "It's just simple guessing." A teammate objects that the line doesn't square with the replies he has seen, and she wants wording that is accurate.

The slide is partly right: AI models like Claude do work by prediction. The word to drop is "simple," because the mechanism behind that prediction is much more complex than most people would think. A better slide keeps both halves: Claude predicts, and the way it predicts is more complex than it sounds. To prepare, she can watch "What happens when you talk to AI?", a 5-minute Claude Academy video tutorial that breaks down the prediction process. It is at https://academy.claude.com/tutorials/what-happens-when-you-talk-to-ai.